`getBaseUrl()` is removed from two backend classes, `AnthropicBackend` and `FoundryBackend`, in the Claude API Java SDK release for API version `2026-10-21`. Both classes offer `baseUrl()` as the method to call. For `AnthropicBackend`, the result is the same value `getBaseUrl()` used to return. For `FoundryBackend`, the result is the URL that requests go to, which ends in `/anthropic`.

```java
// Before
backend.getBaseUrl();

// After
backend.baseUrl();
```